**Forum answer: "What do I have to build myself for a CopilotKit sales dashboard bot?"**

> We already use CopilotKit. I want a chat that draws charts of our sales numbers, plus a report every Monday morning. With Claude Managed Agents, do I write the bridge to CopilotKit and my own scheduler?

Both pieces already exist, with the caveat that Claude Managed Agents is in beta.

For the bridge, there is an AG-UI adapter for Claude Managed Agents. The CopilotKit quickstart, a personal finance assistant in `managed-agents/copilot-kit-ag-ui` of the `anthropics/claude-quickstarts` repository, uses it. Each chat thread is mapped by the adapter to a managed session, which is a running agent instance on the server, and replies stream token by token.

Charts are the other reason this quickstart fits you. Its custom tools render interactive charts inline in the conversation. The two sibling quickstarts present tool activity differently: the app on Vercel's Chat SDK shows a live feed of tool calls as the reply streams, and the assistant-ui app builds messages and tool cards from the session event log. If your users mostly want to watch what the agent is doing, read those as well. If they want charts in the conversation, the CopilotKit one is the closest match.

For Monday's report, use scheduled deployments. This feature runs your agent on a recurring cron schedule, so the weekly job does not depend on someone opening the chat.

What remains for you is the domain work. The quickstart is about personal finance, so the system prompt and the chart tools need adapting to sales data.